An update, a doc or a dashboard inside monday: those are the three forms of output that one plugin's Claude marketplace listing names for its skills. The claim covers every skill, each of which is said to write back into monday as a real item of one of those kinds. It is made for monday CRM, the plugin for running a monday CRM in plain language.